# Long-running work in Claude Code: what version 2.1.349 changed

A background command in Claude Code keeps running while the session moves on. Version 2.1.349 (December 16, 2026) adjusted how such commands begin, how they recover, and what happens to a session nobody is watching.

Commands containing a long `sleep` had been subject to blocking. The release let them run, on every provider, and moved them to the background either at their timeout or when you sent a message. Hooks paid a price for this: a `PostToolUse` hook, which runs after a tool call, got little or no output from a `sleep` command once it moved. Setting `CLAUDE_CODE_DISABLE_BACKGROUND_TASKS=1` avoided the loss, but it switched off all background tasks.

Recovery improved in two cases. In cloud, `-p` and Agent SDK sessions, a background command that reached its two-hour limit no longer ended the wait, because Claude could keep waiting for a long job or resume it. Separately, when a background command was stopped because memory ran low, Claude gained the ability to restart it to continue waiting or to resume a job.

Parallel work received more room. The default number of subagents (helper agents inside a session) running at once rose from 20 to 64, or to 32 with 4 GB of memory or less. `CLAUDE_CODE_MAX_CONCURRENT_SUBAGENTS` chooses another limit.

Two changes concerned unattended sessions. In cloud sessions, the desktop app and VS Code, prompt suggestions appeared less often after 8 consecutive turns started by background tasks, saving usage until you returned. On the self-hosted runner, `--release-idle-session-min` began to also release a session waiting at a nested subagent's permission prompt, so uncommitted changes should be saved in a `post-session` hook.